A paralegal's firm has an agent that lines up the termination clauses of five supplier contracts and compares their wording. The developer added a setting that drops older file contents, and the logs now show the same contracts being opened again and again.

That setting is tool-result clearing on the Claude API, the `clear_tool_uses_20250919` edit under `context_management`, which the Claude Cookbook's March 20, 2026 demo enabled with `context-management-2025-06-27` among its betas. It removes old tool results and keeps the record that the call happened, which suits large output that is no longer needed in view.

Side-by-side comparison is the case for leaving it out. Cross-document analysis needs past tool results visible in full, and an agent cannot re-fetch its way back to a cleared result fast enough, so clearing forces redundant reads. The fix is to remove that edit so all five contracts stay in context.